**Running the discovery provider without SPIRE Server API access**

Sometimes the SPIRE OIDC Discovery Provider used for Workload Identity Federation with the Claude API sits on a node with no route to SPIRE Server, or should not be given the Server's privileged API socket. It can still get the bundle by asking a SPIRE Agent through the Workload API. To set this up, replace the `server_api` block, which uses the privileged socket, with a `workload_api` block containing `socket_path` and `trust_domain`.